A game developer's coding agent reads big source files all afternoon, and the old file contents are crowding its context. She hesitates to discard them, fearing the agent will lose something it needs later.

Tool-result clearing on the Claude API fits her case. It drops old tool results while keeping the record that each call happened, and it is lossless as long as the tool is re-callable. Her files are still on disk, so the agent can read a cleared one again. A Python configuration in the shape of the Claude Cookbook's March 20, 2026 demo, which passed `context-management-2025-06-27` among its betas:

```python
context_management = {
    "edits": [{
        "type": "clear_tool_uses_20250919",
        "trigger": {"type": "input_tokens", "value": 200_000},
        "keep": {"type": "tool_uses", "value": 6},
    }],
}
```

The values are demo settings that need tuning, especially if the agent re-reads what was just cleared. For results that are hard to re-fetch, such as ephemeral APIs or uploads, compaction is worth trying first.